**Q: Aren't `/claude-api latency-optimize` and `/claude-api cost-optimize` just `/claude-api hillclimb` under other names?**

They can share an eval, but they begin in different places. `/claude-api hillclimb` improves a Claude-powered app starting from the eval's failures: you run the eval, read what went wrong, change something and rerun. `/claude-api cost-optimize` starts from where the money goes, and `/claude-api latency-optimize` starts from where the time goes. The eval's role shifts accordingly. In a hill-climb its failures point to the next change, while in the two optimize workflows it is the check that quality holds. They are the natural next step after a hill-climb whose goal was neither cost nor latency, provided spend or speed still matters to you.